Reaching Claude through a cloud platform, such as Amazon Bedrock or Microsoft Foundry, changes the order of steps for offering customers zero data retention (ZDR) on Covered Models under Legacy ZDR. Eligible customers' traffic is not moved until there is confirmation that ZDR has been turned on, and the terms are not accepted until a conversation has taken place. Both the initial contact and the later confirmation involve the company's Anthropic account team.